**Running many support investigations on one setup**

A team building a bug-triage service starts an agent for every incoming ticket. Their home-made system rebuilds the same machine configuration each time, and they want tickets to run in separate containers.

Claude Managed Agents (beta, header `managed-agents-2026-04-01`) handles this with an environment, which defines the configuration of the sandbox where the agent runs. The team creates the environment a single time and refers to its ID whenever a ticket starts a new session. Any number of those sessions can point at the same environment, yet they do not share a machine. Each session receives an isolated sandbox of its own, a fresh Linux container.

In Python, given an existing `agent` and `environment`, every ticket runs this call:

```python
session = client.beta.sessions.create(
    agent=agent.id,
    environment_id=environment.id,
)
```